An administrator named Hana set `autoCompactEnabled` to `false` in managed settings for Claude Code. A developer asks why his full-context message lacks the tip he sees on his personal laptop:

```text
Context limit reached · /compact or /clear to continue · auto-compact is off · /config to turn it on
```

The **Auto-compact** toggle in `/config` writes `autoCompactEnabled` to user settings, and the extra hint appears when auto-compact was turned off there. Claude Code shows it only when a `/config` change would take effect. Managed settings and project settings take precedence over user settings, so with Hana's value in place the toggle would change nothing and the hint stays hidden. It is also absent when `DISABLE_AUTO_COMPACT` or `DISABLE_COMPACT` turned auto-compact off. Before v2.1.235, the line carried no auto-compact hint at all.